Organization instructions, the standing guidance that Claude Enterprise admins add to every conversation in the org, can be used to manage consumption in three ways. They can tell Claude to confirm with the user before generating a token-intensive output format, such as an HTML dashboard, which adds a lightweight check while leaving the capability available. They can reference the team's wiki, best-practices docs or usage guidelines so that Claude surfaces them when relevant. They can also state which model is the default and which workflows need a different one.